One request builder can respect the same basic limits for the two latest Fable releases. It leaves out prefill and sampling parameters, never sets `tool_choice` to `any` or `tool` (that produces a 400), and assumes thinking is running. It can count on 1M tokens of context, up to 128K of output, a 512-token cache minimum, default effort `high` and the Claude Fable 5 tokenizer. These rules hold for both `claude-fable-5-1` (Claude Fable 5.1) and `claude-fable-5-2` (Claude Fable 5.2).